A small drywall contractor spends her evenings with a scale ruler and a stack of printed plans, counting square footage and linear feet by hand before she can quote a job. She uses Claude for other office work and wonders whether anything in the Claude marketplace handles this part of the business, and whether she can trust who built it.

Assemble Pro is a plugin listed in the Claude marketplace for construction takeoff and estimating. Takeoff means measuring quantities from drawings; estimating means turning those quantities into a price. The plugin is made by Assemble Pro and carries the Anthropic verified label on its listing. It covers the work she does by hand: measuring PDF drawings, pricing jobs from her library, and building and sending estimates in Assemble.